Counsel at a machine-parts manufacturer negotiates with customers in the morning and suppliers in the afternoon, and she wonders whether setup will make her answer everything twice in one sitting.

It won't. In the cold-start interview of the commercial-legal plugin (Anthropic's claude-for-legal repository), a user who picks both sides goes through Part 2, the playbook of negotiating positions, once for sales-side. Those answers are written to `### Sales-side playbook`. Sales-side comes first because it is usually the smaller surface, being mostly the company's own paper. She builds purchasing-side afterward with:

```
/commercial-legal:cold-start-interview --side purchasing
```

A colleague who only buys or only sells picks one side. Part 2 then runs once, writes to the matching subsection (`### Sales-side playbook` or `### Purchasing-side playbook`), and leaves the other subsection with its placeholder pointer.